**What does the SignNow plugin on the Claude marketplace actually do?**

It automates eSignature workflows, meaning the process of getting documents signed electronically, directly from Claude. The connection is made by the SignNow MCP server, which links Claude directly to your SignNow account. Once the two are linked, you can manage the entire eSignature workflow through conversation: you talk to Claude, and Claude performs the actions in SignNow. The marketplace listing sums the plugin up in one line, "Automate eSignature workflows directly from Claude", and offers an "Add to Claude" link.